To answer help requests from policy, Claude needs the IT knowledge base, and to pass decisions to the owner it needs the ticket queue. Both have to be connected to the IT help channel itself. The work also has to be assigned as a continuing job so that it applies to each new request. In Claude Tag, the product that places @Claude in a channel, that kind of continuing assignment is called a standing responsibility.